Someone maintaining a bike-shop support bot wants just two runtime columns and a friendlier criterion name in the eval report. He assumes this means writing new code to read the run directory, and starts sketching it.

No such code is needed for a hillclimb eval report. The adapter is the piece that reads a run directory and produces `state.json` (schema `hillclimb/v2`) for the renderer. The built-in adapter passes `perf_fields` and `metrics` through from `.claude/hillclimb/<flow>/_state.json` when they are present there. Writing that file overrides the columns:

```json
{
  "metrics": [{ "id": "resolved", "label": "Resolved", "kind": "binary" }],
  "perf_fields": [{ "id": "cost_usd" }, { "id": "latency_s" }]
}
```

If `_state.json` omits `metrics`, the built-in adapter infers them from the union of `grade` keys instead.